**`audit_gap` in openshell-policy**

An `audit_gap` is what the collector of the openshell-policy reference (anthropics/claude-quickstarts) records when evidence may be missing. It is written when the NVIDIA OpenShell gateway reports skipped lines, or when the gateway cannot resume a stream from the saved cursor because its buffer moved on or it restarted. `shrink`, the step that removes unused grants, refuses any window containing a gap. A gateway that stops answering does not end the collector, which tries again. After a lost cursor, it replays whatever the gateway still buffers, which can count an event twice and so can only overstate use.